**Loud and quiet changes in the Claude tooling for API version `2026-10-21`**

Some changes in this upgrade remove a name outright, so the old code visibly stops working. Others leave the code valid and alter what it does. Sorting them this way shows where manual inspection is needed.

**Names that are gone**

- *`ant` CLI 2.0.0.* `--api-key` and `--auth-token` no longer exist, and using either ends the command with `flag provided but not defined`. They were dropped because command-line values are exposed in shell history and process listings. Keys move to `ANTHROPIC_API_KEY`, `--api-key-stdin`, or `ant auth login`. Tokens move to `ANTHROPIC_AUTH_TOKEN` or `--auth-token-stdin`.
- *Go SDK.* `vertex.DefaultVersion` and `bedrock.DefaultVersion` are removed, and the minimum toolchain is Go 1.25.
- *Java SDK v3.* `FoundryBackend.getResource()` is now `resource()`. On `RequestOptions`, five getters lose their `get` prefix and become `responseValidation()`, `timeout()`, `followRedirects()`, `fallbackState()`, and `openTelemetry()`. All six return an `Optional` where v2 returned a value that could be `null`.

**A name that stays with a new type**

In C# SDK v13, a union class (one type that stands for several variants, such as `ContentBlock`) exposes `Type` as `ApiEnum<string, T>` instead of v12's `JsonElement`:

```csharp
if (block.Type.Value() == ContentBlockType.ToolUse) { }
```

This replaces `block.Type.GetString() == "tool_use"`. A variant class is unaffected, so `TextBlock.Type` remains a `JsonElement`.

**A setting that is accepted and ignored**

The C# v13 adapters returned by `AsIChatClient()` disregard three sampling options: `ChatOptions.Temperature`, `ChatOptions.TopK`, and `ChatOptions.TopP`. Code that assigns them no longer affects the request, so search for those three property names wherever an `IChatClient` wraps Claude.